**`results.jsonl` in eval hill-climbing**

`results.jsonl` is the per-case results file in the `/claude-api hillclimb` workflow, which improves a Claude-powered app through repeated runs of a fixed eval. It holds one JSON line per case per rep, where a rep is one repetition of a case. Lines are appended as each case completes, so a crash partway through a run doesn't lose finished work. The `baseline/` directory and each round directory (`v1/`, `v2/` and so on) have their own copy.